Halfway through a refactoring that Claude was carrying out on her laptop, Ingrid's app crashed. She had begun keeping a notepad of completed steps so that she could tell Claude where to pick up. Her company runs Claude Desktop as a third-party (3P) deployment with its own model provider.

Crash recovery, which Claude Desktop v19.56994.1 (2026-12-22) added for local Code sessions in 3P deployments, handles this case. If the app crashes while Claude is working, Claude continues when the session is reopened. Ingrid only has to open the same session again.

Two cautions apply. Claude may repeat the step that the crash cut off, so she checks whether that step ran twice. Claude also uses the model provider without asking first, so reopening the session is enough to send requests.